A direct connection is one way for self-hosted Claude Managed Agents servers to leave PgBouncer transaction mode before the upgrade to 0.20.0. It means pointing the servers' connection string at the database itself, and on Kubernetes that string is `database.url`. This edit goes into the files of both the old and the new release, which keeps a rollback on the direct connection too. Apply it only to the release that is running at the moment. Beforehand, allow 29 connections per server on Docker Compose or 58 on Kubernetes.